**Q: Repo has both `AGENTS.md` and `CLAUDE.md`. Claude Code reads both, yes?**

Not by default. What Claude Code reads depends on which instruction files exist:

- An `AGENTS.md` with no `CLAUDE.md` or `CLAUDE.local.md` in your working directory or above it: Claude reads `AGENTS.md`.
- An `AGENTS.md` plus a `CLAUDE.md` or `CLAUDE.local.md` in your working directory or above it: Claude reads only your `CLAUDE.md` files.
- A `CLAUDE.md` that already imports `AGENTS.md`: Claude reads the `CLAUDE.md`, with `AGENTS.md` included through the import.

Your repository falls under the second case unless its `CLAUDE.md` imports `AGENTS.md`. To change the default, adjust the **Project instructions** setting. Reading `AGENTS.md` directly needs Claude Code v2.1.277 or later.